A label like "Read the contracts" tells you which stage an agent-written program has reached while it runs many agents in the background. In Claude Managed Agents (beta), a workflow can split its job into such named stages, and the events that report them let you track how the workflow run is advancing. Each named stage is called a phase, and its events are phase events.